**Testing resumption with a brief response**

A developer who tries out resumption on the Claude API with a small, quick response may see it stop with no resumption token attached. That outcome is possible because of the response's length: short responses might not receive a token. The beta feature involved, Resumable Messages, is meant for long output, such as a 20,000-word guide, that has to pause and finish in a later request.